**Code review: adopting the Managed Agents async tools tutorial client**

*Change under review:* a teammate copied the Python tutorial client for async tools in Claude Managed Agents (beta, `managed-agents-2026-04-01`) into our release service. Async tools let the client message the agent while the custom `deploy` tool runs in the background.

```python
def run_deploy(tool_input: dict[str, object]) -> str:
    time.sleep(2)
    if "branch" not in tool_input:
        raise ValueError("branch is required")
    return "Deployed to staging."
```

**Comment 1.** This is still the stand-in. It sleeps, checks for `branch`, and reports success without deploying anything. Swap in our real deployment code before merging. If you first want to demo the release note draft arriving ahead of the deploy result, be aware that 2 seconds can elapse before the `claude-opus-5-6` agent has written it. Set the sleep to 60 seconds and use a new session for that run.

```python
case "session.status_idle":
    if event.stop_reason.type != "requires_action":
        print(f"Session idle: {event.stop_reason.type}")
        break
```

**Comment 2.** The PR description says this branch exits only on `end_turn`. It doesn't. Every idle stop reason apart from `requires_action` (a call waits on you) gets printed and breaks the loop. Please read Anthropic's documentation on how a thread goes idle after a stop, which covers the runs where another reason appears on the last line.

**Comment 3.** Confirm that the program's premises match our sessions. It expects exactly one call to `deploy`, no budget, and no additional call that waits on us.

**Comment 4.** Failure handling is missing. A stream that ends early is one failure we have to deal with before this runs in our application.